**Agent-side and session-side changes compared**

The Slack × Claude Managed Agents quickstart (`managed-agents/slack` in anthropics/claude-quickstarts) connects Slack mentions to Managed Agents sessions. Its CLAUDE.md names two places to edit when extending it, and an extension may involve one or both.

| | Agent side | Session side |
|---|---|---|
| File to edit | `agents/slack-assistant.md` | `src/agent.ts` |
| Example extension | Multiagent | GitHub repo mount |
| Setting involved | `multiagent` | `resources` on `sessions.create` |

After an edit to the agent file, a bare `ant apply --yes` (run with the `ant` command-line tool) publishes the change as a new agent version.

**Multiagent** belongs to the agent definition. It sets up a coordinator with a roster of subagents through this entry in `agents/slack-assistant.md`:

```
multiagent: {type: coordinator, agents: [./<other>.md]}
```

The roster lists another agent by file path. `ant apply` resolves that path and pins the version.

**A GitHub repo mount** is requested when the session is created. Passing the following on `sessions.create` mounts a repository into the session container:

```
resources: [{type: "github_repository", ...}]
```

Two more extensions are described by their events instead of by a configuration key. Outcomes provide a rubric-graded iterate loop, which uses a `user.define_outcome` event in place of `user.message`. Custom tools run on the host side, by way of the `agent.custom_tool_use` and `user.custom_tool_result` events.